# Worked Example: A Revenue-by-Region Bar Chart

The fsi-strip-profile skill, in the investment-banking plugin of Anthropic's anthropics/financial-services GitHub repository, produces strip profiles, meaning company profiles of one to four slides for pitch books and deal materials. It offers PptxGenJS examples of a horizontal bar chart, a pie chart and a line chart. Each passes a chart type (`pptx.charts.BAR`, `pptx.charts.PIE` or `pptx.charts.LINE`), an array holding `name`, `labels` and `values`, and an options object to `slide.addChart`. The bar version, with its sample data, looks like this:

```javascript
slide.addChart(pptx.charts.BAR, [{
  name: 'FY2024 Revenue by Region',
  labels: ['North America', 'EMEA', 'China', 'APLA'],
  values: [21.4, 13.6, 7.6, 6.7]
}], {
  x: 5.0, y: 4.1, w: 4.5, h: 3.0,  // Fits in bottom-right quadrant (4:3)
  barDir: 'bar', chartColors: ['FF6B35'], showValue: true,
  dataLabelFontSize: 10, catAxisLabelFontSize: 10, valAxisLabelFontSize: 10,
  dataLabelFormatCode: '$#,##0.0B',
  title: 'Revenue by Geography', titleFontSize: 12, titleBold: true
});
```

The horizontal chart comes from combining `pptx.charts.BAR` with `barDir: 'bar'`. Setting `showValue: true` puts the values on the bars, and `dataLabelFormatCode: '$#,##0.0B'` controls their format.

When the chart is adapted for a real company, the skill's quality checklist for all slides applies. The slide must carry actual data and no placeholder text, so the sample regions and values give way to the company's own. Scaling has to be consistent, $mm or $bn but not mixed. The chart must render correctly, no text may overflow or be cut off, fonts and colors must stay consistent throughout, and sources must be cited. The checklist sets the overall standard at investment banking quality, "GS/MS/JPM standard". For creating the PowerPoint file, the skill points Claude to the PPTX skill.